**429 errors on the Claude API: what to check**

A 429 error from the Claude API may leave a developer worried that the rate limit is too low. The place to look is Settings > Limits, which shows the organization's usage tier. That tier is what the rate limit depends on, and it rises automatically from Tier 1 to Tier 4 as the organization reaches certain thresholds while using the API. More information is on the Rate limits page in the Claude docs.